`memory.base` is the directory path held by a `MemoryToolHandler` instance, the Python backend that the Claude Cookbook context engineering notebook defines for the Claude API memory tool (`memory_20250818`). It is the real location behind the agent's `/memories` directory. Since the tool runs client-side and the application owns the storage, ordinary file reads show what Claude saved. The notebook prints each file's name this way after Session 1, along with a token count and the first lines:

```python
for f in sorted(memory.base.iterdir()):
    content = f.read_text()
```